**SEP-2468 and the two OAuth mix-up mitigations**

SEP-2468, a Model Context Protocol (MCP) proposal created on 2026-03-25, points out that OAuth specifications describe two defenses against mix-up attacks, where a client is tricked into linking an authorization response to the wrong authorization server. The first is requiring the issuer (`iss`) parameter. The second is using a unique `redirect_uri` for each issuer that the client interacts with. Of these two, SEP-2468 recommends the issuer mitigation for MCP environments.